A missing or faulting OS Microsoft Entra broker does not have to end a sign-in in Claude Desktop on third-party (3P), because the broker flow can carry on in the system browser. Two preparations apply: the redirect URIs for the broker flow and the browser flow are both registered, and `resource` stays unset. The browser attempt can still be refused by a Conditional Access policy that checks the device, and any refresh token returned after the fallback is stored by the app. The boolean that enables this is `browserFallback` in `inferenceIdpOidc`, available since version 2.7032.0.